**When a mid-conversation effort change won't work**

An application that runs Haiku 5.5 with thinking disabled, or Sonnet 5.5 with its `between_tools` thinking setting, cannot switch effort levels by appending a message on the Claude API. Under adaptive thinking, in which the model chooses its own amount of thinking, every Claude 5.5 model can. The switch is a system message whose content is empty and whose `output_config` names the new level:

```json
{"role": "system", "content": [], "output_config": {"effort": "high"}}
```

This is the per-message form of effort, enabled through the `mid-conversation-output-config-2026-07-01` beta.